Sometimes Anthropic executes the Business Associate Agreement (BAA) and turns on HIPAA readiness for a Claude API organization in place of self-serve setup. That happens after an organization admin contacts the Anthropic sales team because the **HIPAA compliance** card isn't visible in the Claude Console, provided the cause is not a company confirmation that the organization doesn't process protected health information (PHI). An admin who does see the card but finds **Enable** disabled goes to Anthropic support or the account team.